**Anthropic's approval for customer-owned storage**

Approval from Anthropic is a condition for registering a bucket for customer-owned storage in Enterprise Frontier Safeguards (EFS, in beta). It is distinct from API access. An organization may be able to send Claude Admin API requests for External Storage, which is Anthropic's record of a bucket, and still lack approval. In that state the registration request fails, and the response directs you to contact your Anthropic account team.